Turning on agent tokens happens implicitly on a self-hosted Claude Managed Agents server: setting any agent identity value enables the feature. That includes `agent_identity.actor.enabled` and `agent_identity.direct.audiences`. From then on, the server needs an `https://` URL to put in each token's `iss` claim and a single location for the signing key. The URL goes in `agent_identity.issuer`, which has no default. The key location is `key_file`, `key_secret`, or `kms_key` under `agent_identity`, and you set exactly one of them.